The `MeetingServiceEventListener` template in the Zoom plugin's Windows Meeting SDK reference (Anthropic's knowledge-work-plugins repository) has four handlers beyond `onMeetingStatusChanged`. `onMeetingStatisticsWarningNotification(StatisticsWarningType type)` logs the warning type. `onMeetingParameterNotification(const MeetingParameter* param)` logs only after checking that `param` is not null. `onSuspendParticipantsActivities()` prints "Participants activities suspended". `onAICompanionActiveChangeNotice(bool isActive)` reports whether AI Companion was activated or deactivated.

```cpp
void MeetingServiceEventListener::onMeetingParameterNotification(
    const MeetingParameter* param) {
    if (param) {
        std::cout << "Meeting parameter notification" << std::endl;
    }
}
```